**Code review flagged missing cleanup on my browser driver**

*My reviewer says I forgot to close the browser. I thought the tool runner owned the toolset once I handed it over. Is she just being picky?*

She's correct. The tool runner, which runs the agentic loop, never closes the browser toolset (a beta class in Anthropic's Python and TypeScript SDKs). That lets one instance serve several runs, and it leaves closing to you once you're done. In TypeScript, a `finally` block handles it. `ExampleBrowser` stands in for a real provider's driver class:

```typescript
const browser = new ExampleBrowser();
try {
  // one or more client.beta.messages.toolRunner({...}) runs
} finally {
  await browser.close();
}
```

In Python, open the driver with `with ExampleBrowser() as browser:` and do your runs inside that block.